**Sessions that were waiting on you when the machine stopped**

Suppose a Claude Code background session had finished its turn and was holding for an answer, a fix, or a retry from you when the computer shut down. Or suppose you had already attached to that waiting session, sent your answer, and Claude hadn't finished acting on it. Neither session appears as failed or stopped when you next run `claude agents`. Agent view, which is in research preview, lists both under `Needs input`.